**Q: If I run a profiler on my slow service, it'll tell me what's wrong with the code, right?**

Only partly, in Anthropic's account. The article "Optimize code performance quickly," published on claude.com on October 6, 2025, says profiling reveals where time gets spent but not why specific code paths are inefficient. It adds a warning about live systems: production profiling requires careful sampling so that the measurement doesn't hurt performance further. The result, as the article describes it, is data pointing to slow functions without a clear path to optimizing them. A profiler can name the function that is slow, but the reason for the slowness still has to be worked out.